A university research computing team is moving its Claude Code instructions out of a separately deployed file and into the settings file it already manages. Elif, who maintains the lab machines, worries that the text will now reach fewer people or load in a different order relative to each researcher's own notes.

Neither changes. Content placed in the `claudeMd` key of `managed-settings.json` applies to all users on the machine, in any repository. Its precedence equals that of a managed CLAUDE.md file, the organization-wide instruction file: it loads before the user CLAUDE.md and before the project CLAUDE.md.

Elif must keep the key in managed or policy settings, because `claudeMd` does nothing in user, project or local settings. Guidance for a single lab's repository belongs in a committed project CLAUDE.md.